The social-content-engine skill, found in Anthropic's small-business plugin, has Claude generate Canva designs in parallel rather than sequentially. Every design in the current batch is fired at once and all jobs are polled concurrently. Once all of them are complete, Claude exports each design, verifies it visually, and only then presents the set. The skill notes that producing designs one at a time makes the owner wait through N round trips instead of one.